The `ref` parameter of a `completion/complete` request in the Model Context Protocol (MCP), schema version 2026-07-28, is required and accepts one of two types: a `PromptReference` or a `ResourceTemplateReference`. A `PromptReference` identifies a prompt, with `type` set to `"ref/prompt"` and the prompt given in `name`. Clients send `completion/complete` to servers to ask for completion options.

```json
"ref": {
  "type": "ref/prompt",
  "name": "code_review"
}
```